**Who is ahead on the same target**

When a competitor sits at threat Level 1 and acts on the same target as the asset under study, three extra questions come up: who is ahead (timeline risk), how serious the competitive threat is, and in what way its mechanism differs from the subject asset. Answering them, in addition to the efficacy, safety and dosing data gathered for Level 1–2 competitors, is part of the Research phase of asset-comps, a skill in Anthropic's anthropics/life-sciences GitHub repository.